With Managed Agents, the web fetch tool works on all models across three platforms: the Claude API, Claude Platform on AWS, and Claude Models on Google Cloud (Anthropic managed). Web fetch lets Claude retrieve webpages and PDF documents, and it is on by default once the agent toolset is added. In Managed Agents it lacks `max_uses`, `citations` and `cache_control`. Microsoft Foundry differs: whether a deployment is hosted on Azure or on Anthropic, web fetch availability there names only the Messages API.